Half a second per batch of ads replaced hours of copy-pasting for Anthropic's Growth Marketing team, Anthropic reported in its July 24, 2025 article on Claude Code. Up to 100 ad variations could be generated programmatically by identifying frames and swapping headlines and descriptions. The tool that did this was a Figma plugin the team had developed.